The internal organization is where a company that offers Enterprise Frontier Safeguards (EFS) on Claude Platform keeps its own use of Claude, apart from the organization that carries its customers' traffic. Two workspaces within a single organization don't satisfy this separation. In the Verification Portal, the setup steps on the Enterprise Frontier Safeguards card can create this organization or link an existing one, and the link is permanent.